**Q: What counts as a "loser weakness" for skill-creator's Post-hoc Analyzer?**

A loser weakness is something that held back the skill whose output lost a blind comparison. In step 6 of its process, the Post-hoc Analyzer agent in Anthropic's skill-creator plugin (`anthropics/claude-plugins-official`) considers four kinds:

- ambiguous instructions that led to suboptimal choices
- missing tools or scripts that forced workarounds
- gaps in edge case coverage
- poor error handling that caused failures

The agent's output template includes sample entries, such as "No script for validation, agent had to improvise and made errors" and "No guidance on OCR failure, agent gave up instead of trying alternatives".